`autoMode.classifyAllShell` is a Claude Code setting introduced in version 2.1.193 (June 25, 2026). It routes all Bash and PowerShell commands through the auto-mode classifier. Without the setting, only commands that match arbitrary-code-execution patterns go through the classifier. Version 2.1.193 also started displaying the reason for an auto-mode denial in three places: the transcript, the denial toast and the recent denials listed in `/permissions`.